Chain 3 is the only scheduled chain in Claude for Manufacturing, a plugin in Anthropic's claude-plugins-official GitHub repository. It rewrites the plant's morning production report overnight, so the report already exists before anyone asks for it. The plugin's scheduling document, `shared/scheduling.md`, calls this overnight rewrite the plugin's clearest demonstration of its own concept.